An internal wiki export of 650,000 words used to fit in one request when a knowledge-search tool ran on a Claude model older than Claude Opus 4.7. The developer plans to move to Claude Fable 5.2, sees the same 1M-token context window, and assumes that nothing changes.

What changed is the tokenizer, which splits text into tokens. The current one was introduced with Claude Opus 4.7 and fits roughly 555k words, or 2.5M Unicode characters, in 1M tokens. Models before it fit about 750k words in 1M tokens. An export of 650,000 words sits under the old figure and over the new one, so it needs trimming or splitting. A character count against 2.5M gives another rough check. The companion estimate of roughly 150k words for 200k tokens matches the older ratio and should not be scaled up for the current tokenizer.